**Automatic compaction is on, yet my Claude Haiku 5.5 requests still land in the expensive long-prompt range. Why doesn't it kick in sooner?**

Compaction at a token threshold has a default `trigger` of 150,000. On the Messages API, Claude Haiku 5.5 charges 5 times as much for every token of a request once the prompt passes 100,000 tokens, so the default fires well after the price has risen. Set `trigger` a little below 100,000 minus your prompt's largest growth between requests. If the prompt can grow by 20,000 tokens in one step, that means a little below 80,000. In Anthropic's test with 10,000-token turns, a `trigger` of 90,000 cost 70% less per request than the default.